**Worked example: the allocation and drift tables**

Suppose an advisor runs the portfolio-rebalance-review skill from Anthropic's Claude for Financial Advisors plugin on a household that has an assigned model as its reference and holds an illiquid sleeve (a portion of the portfolio that cannot readily be traded). The skill's template, `templates/drift-analysis.md`, supplies two tables.

Current Allocation comes first:

```markdown
| Asset Class | Value | % of Household |
|---|---|---|
| | | |
| **Total** | **[$]** | **100%** |
```

The percentages total 100%. Suppose the analytics pass ran and the analytics platform flagged some holdings. A "Fund health" line under the table then lists those flags per holding, as returned, each marked †, and a note reads "† flagged by [platform]; not a recommendation". Had the pass not run, or returned no flags, the line would be left out.

Next is the drift table, whose heading names the assigned model exactly as the Data Note labels it:

```markdown
| Asset Class | Target % | Current % | Drift | $ Over/Under |
|---|---|---|---|---|
| | | | | |
```

If the household's sleeves did not match the model's one to one, a single line above the table explains how they were mapped. Where they did match, that line is omitted.

Now suppose the illiquid sleeve sits outside its band. The template has this recorded as a pacing signal and not as a trade instruction, since the sleeve cannot be traded back.

A different request changes the output. If the advisor had only ever asked a risk or scenario question, with no reference to drift against, the entire Drift vs. [Reference] section would be omitted, table included.